Archiving of a workflow run's threads is handled by the server in Claude Managed Agents (beta). A run is one execution of a program the agent wrote to run many agents, and each of its threads is archived no later than the run's end. It can happen sooner, once the thread returns its result or the run finishes with it. The server first stops a thread that is still running or waiting on your client. An archived thread remains in the thread list with status `terminated`.